**A VS Code selection that carried over between sessions**

Starting with Claude Code 2.1.45 (February 17, 2026), a VS Code user who picked project, user or session as the destination for a permission found that selection still in place in later sessions. The change applied to the VS Code integration of Claude Code. The remembered selection is called the permission destination choice.